Dropped thinking blocks are `thinking` blocks that the Claude API discards, under the opt-in `drop_block` behavior, because they no longer match the conversation that produced them. This happens on models with preserved thinking, such as Claude Fable 5.2. The API does not bill for the dropped blocks. Dropping still has a cost, because the model re-creates the reasoning it can no longer read, and that can increase output tokens.